An industrial designer has shaped a bottle with a distinctive ridged grip, and the company wants to claim that look as its brand. The question is whether the ridges are only identifying or actually do a job. The `/ip-legal:clearance` skill in the ip-legal plugin of Anthropic's claude-for-legal repository addresses this with the functionality bar in its knockout check, the review of intrinsic problems that kill a mark regardless of prior registrations. According to the skill, this bar applies to design marks and trade dress. A feature is functional when it is essential to use or affects cost or quality. Claude is told to flag it when the mark is a design mark and the feature performs a function, giving a one-line reason. The output is a first pass for an attorney, not a clearance opinion.